Prints at a 3D-printing farm started warping once the bed-temperature note changed. Two suspects exist: last night's agent run and a sync job that uses its own API key. The developer needs to know which one wrote what.

The note is in a Claude Managed Agents memory store (public beta), where every mutation leaves an immutable memory version. `client.beta.memory_stores.memory_versions.list` can filter those versions by `session_id` or by `api_key_id`, so each suspect gets a query in the Python SDK:

```python
for v in client.beta.memory_stores.memory_versions.list(store.id, session_id=session_id):
    print(f"{v.id}: {v.operation}")

for v in client.beta.memory_stores.memory_versions.list(store.id, api_key_id=api_key_id):
    print(f"{v.id}: {v.operation}")
```

Each version also records `created_by`, an actor object whose `type` is `session_actor`, `api_actor` or `user_actor`. Reading that field on the offending version tells the developer what kind of actor made the change.